`deleted_version_ids` is an optional array of strings on the Claude Compliance API's `claude_skill_deleted` activity, returned by `GET /v1/compliance/activities`. For a deletion that removed a skill's versions in the same request, it lists the IDs of those versions, up to the newest 1000. Its companion field, `versions_deleted`, gives the exact number of versions removed. Whenever `versions_deleted` is larger than the length of `deleted_version_ids`, the array has been truncated.